**Specific names over generic ones**

A file called `forward-email.ts` is too generic for a one-click action in Anthropic's Email Agent Demo, and `forward-bugs-to-engineering.ts` is the preferred form. In the same way, `summarize-weekly-updates-from-ceo.ts` replaces `summarize-emails.ts`. Templates are supposed to match a user's real workflows, vendors, teams and processes, and the kebab-case filename reflects that particular operation. This convention is the file naming step in the instructions of the demo's `action-creator` skill.